**Carrying memory over to a new third-party configuration**

After a switch of third-party configuration, new tasks in Claude Desktop can draw on your earlier memory and global instructions immediately. Two conditions matter. Paused memory doesn't come over, and instructions you had already set in the new configuration stay as you wrote them. The feature responsible is the automatic copy of earlier third-party sessions in Claude Desktop on third-party (3P).